# If-then card: surprises during a Helm MCP tunnel domain or ID fix

Keep this card open while deploying a corrected value on a Claude Enterprise MCP tunnel whose server certificate is issued by the setup component. Commands use the install name `mcp-tunnel`, so substitute yours if it differs. A research preview tunnel must be on release 3.0.0 or later.

**If new pods won't start,** check whether setup has passed. They can't start once this command has removed the stored domain, and they stay blocked until setup passes:

```bash
kubectl -n mcp-tunnel patch secret mcp-tunnel -p '{"data":{"tunnel-domain":null}}'
```

For that reason you prepare the `helm upgrade` beforehand without running it and run it immediately after the patch. On Argo CD, there is no command to prepare, and you start a full sync immediately.

**If setup fails,** correct the setup error. Then repeat the command, or repeat the sync on Argo CD.

**If a gateway pod shows `Terminating`,** wait. List the pods again:

```bash
kubectl -n mcp-tunnel get pods -l app.kubernetes.io/component=gateway
```

Continue only when setup has passed, any rollout has ended and no listed pod is `Terminating`.

**If the upgrade succeeded and you're tempted to stop,** restart anyway, since the upgrade doesn't always replace the pods:

```bash
kubectl -n mcp-tunnel rollout restart deployment/mcp-tunnel
```

**If an Owner sees this install's certificate authority (CA) fingerprint revoked** under **Certificates** on the correct tunnel's page, replace the CA that setup created now. Record the old fingerprint and use it during credential cleanup, both to compare CA fingerprints and to revoke credentials on the wrong tunnel.